**The server won't start after moving self-hosted Claude Managed Agents to 0.20.0**

*Symptom:* settings that worked on release 0.18.0 were carried over to release 0.20.0, and the server doesn't start. Release 0.20.0 reads custom headers and log export differently, and three values in those areas block startup.

**Check 1: a custom header with a reserved name.** Custom headers are configured in `inference.headers`. Release 0.20.0 reads each underscore in a header name as a hyphen and then refuses reserved names. An entry named `x_api_key` is read as `x-api-key`, which is reserved. Delete that entry.

**Check 2: two header names that collapse into one.** The same conversion can produce a duplicate. If `inference.headers` holds both `x_team_name` and `x-team-name`, the server sees `x-team-name` twice, and a repeated name stops it from starting. Keep one of the two. To find such pairs, rewrite every name with hyphens on paper and look for matches.

**Check 3: an unsupported `OTEL_LOGS_EXPORTER` value.** Release 0.18.0 ignored this variable, so a leftover value may never have caused trouble. Release 0.20.0 acts on it:

| Value | Result on 0.20.0 |
|---|---|
| `otlp`, `console`, or `none` | Accepted |
| Anything else | The server doesn't start |

Unset the variable unless you want the server log exported. Switching it to `otlp` just to get past the failure has a consequence: the server log then goes to your OpenTelemetry collector, and its lines can identify people.

All three checks can be done ahead of an upgrade, while the old release is still running, by editing only the new release's files.